`memory_store_id` is set per session in Claude Managed Agents, which allows one agent config to be shared while memory stays separate. The field identifies a memory store (public beta, a collection of text documents that persists across sessions). A developer keeps one store for each end-user, team or project and passes the matching ID in `resources[]` at session creation. In Python:

```python
session = client.beta.sessions.create(
    agent=agent.id,  # same agent for every project
    environment_id=environment.id,
    resources=[{"type": "memory_store", "memory_store_id": project_store.id}],
)
```